**One dropdown, two very different removals**

With the quiz-generator sprint over at an e-learning company, an admin wants to take a data scientist off that project while leaving her access to the grading project intact. Both projects are workspaces, meaning separate areas inside one Claude Platform organization.

The admin opens the Members page in the Claude Console (`platform.claude.com/settings/members`) and checks the **Workspace** dropdown before touching anything else. It must show the quiz workspace. When it shows **All**, the **Remove member** action takes the person out of the entire organization, which would end her grading work too.

With the quiz workspace selected, the admin opens the three-dot **More actions** menu at the end of her row, selects **Remove member**, and confirms with **Remove**. Removal from a workspace isn't possible for organization admins or billing members while they hold those organization roles.